**Calling `summarize_long_document` on several documents**

`summarize_long_document`, a Python function in the Claude Cookbook guide "Summarization with Claude" (August 7, 2024), takes a single `text` argument, splits it into chunks, summarizes each chunk with Claude and merges the results into a meta-summary. To cover several related documents, the guide concatenates them into one string first and passes that string in.

```python
from data.multiple_subleases import document1, document2, document3

text = document1 + document2 + document3
long_summary = summarize_long_document(text)
print(long_summary)
```